# Typed values in the effective organization settings response

The Claude Compliance API reports the settings enforced for an organization through `GET /v1/compliance/organizations/{organization_id}/settings`. Its response holds a `settings` array in which every entry is a typed object, and the type determines how the value should be read.

A Boolean entry has a `name` and a `value` that is true or false. An Integer entry has `type: "integer"` and a `value` that is a number or null, where null says that no limit or value is in force. A String entry has `type: "string"`, and its null says that nothing is configured.

```json
[
  {"name": "security_posture_page_enabled", "value": true},
  {"type": "integer", "name": "security_posture_comparison_window_days", "value": 30},
  {"type": "integer", "name": "account_session_duration_seconds", "value": null},
  {"type": "string", "name": "claude_code_default_worker_environment_id", "value": null}
]
```

Security Center appears twice in this illustrative excerpt. The Boolean `security_posture_page_enabled` says whether the Security Center page in organization settings is on, and the integer `security_posture_comparison_window_days` gives the span of changes it is set to show, either 7 or 30 days.

Integer names often carry their unit. `account_session_duration_seconds`, shown to admins as "Shortened session length", counts the seconds after which members must sign in again. `claude_in_slack_session_retention_days`, the "Retention policy" admin setting for Claude Tag, counts the days of inactivity after which Claude Tag sessions can be deleted. Deletion can happen even while Claude Tag is off, some sessions are kept longer, and the value is null while the retention setting is off.

The String example, `claude_code_default_worker_environment_id`, holds the ID of the default environment for Claude Code cloud sessions ("Default environment"). The null above means that no value is configured for it.